**How to strip live keys from Bash commands in Claude Code**

A hook in Claude Code is deterministic code that runs at a fixed point in the agent loop. The PreToolUse event fires before a tool call, so a hook there can refuse a risky command or rewrite it. This guide sets up the rewriting approach, called redaction: the command still runs, but without the secret.

1. Register the hook in `.claude/settings.json`. Commit the file to share it with your team.

```json
{
  "hooks": {
    "PreToolUse": [
      {
        "matcher": "Bash",
        "hooks": [
          {
            "type": "command",
            "command": "${CLAUDE_PROJECT_DIR}/.claude/hooks/redact-secrets.sh",
            "args": []
          }
        ]
      }
    ]
  }
}
```

2. Save the script as `.claude/hooks/redact-secrets.sh`. It requires `jq`.

```bash
#!/bin/bash
# Replaces live-looking keys before the command runs.
jq 'if (.tool_input.command // "" | test("sk_live_\\w+")) then {
  hookSpecificOutput: {
    hookEventName: "PreToolUse",
    permissionDecision: "ask",
    permissionDecisionReason: "Replaced a live key with a placeholder",
    updatedInput: (.tool_input | .command |= gsub("sk_live_\\w+"; "REDACTED"))
  }
} else empty end'
```

3. Make the script executable with `chmod +x`, then run `/hooks` to confirm that the hook is registered.

When a Bash command contains an `sk_live_` key, the script swaps the key for `REDACTED` before anything executes. Its decision is `ask`, so Claude Code shows you the rewritten command and waits for your approval. After you approve, the command runs with the placeholder in place of the key.

Be careful about changing `ask` to `allow`. That change removes the approval prompt for every command that matches the pattern. To refuse matching calls outright, return `deny`, which is blocking rather than redacting. Either way, the hook applies its rule every single time.